An unmatched `mcp_server_url` leads to an unauthenticated connection attempt in Claude Managed Agents (beta). Each MCP credential in a vault is keyed by this URL, and its token is injected when the agent connects to a server at that address. When none of the session's vault credentials matches the server, the platform still tries to connect, only without authentication. The attempt errors if the server requires authentication.